In the Plugins API, `POST /v1/organizations/plugins` publishes a plugin that does not exist yet. One request produces two things: an organization-owned plugin and that plugin's first version. The first version becomes the served version, meaning the one members receive, and the response returns the plugin object. The call needs an Enterprise Admin API key with the `write:plugins` scope, and the uploaded content has to meet the API's upload requirements. The Plugins API serves Claude Enterprise organizations only; Claude Platform (Claude Console) organizations and organizations with HIPAA readiness enabled cannot use it.